How far can a tool reach when your own worker runs it? Exactly as far as the sandbox does. If you configured the sandbox with access to an internal fulfillment system, the tool can call that system; a service, credential or outbound network path that you did not configure is unavailable to it. This boundary comes from where the code runs: in Claude Managed Agents (beta), a custom tool served from a self-hosted sandbox worker lives inside that sandbox.